`create` and `createStream` are two methods on `$client->messages` in the Anthropic PHP SDK, and they differ in what they return from the Claude API. `create` returns a complete message, with its blocks in `$message->content`. `createStream` returns a Server-Sent Events (SSE) stream that is read with `foreach`:

```php
$client = new Client();

$stream = $client->messages->createStream(
    maxTokens: 1024,
    messages: [['role' => 'user', 'content' => 'Hello, Claude']],
    model: Model::CLAUDE_OPUS_5_6,
);

foreach ($stream as $event) {
    echo $event->type . PHP_EOL;
}
```

Events arrive incrementally only if the HTTP client returns the response body incrementally.